`dispatcher.retentionDays` needs attention before a Kubernetes upgrade of self-hosted Claude Managed Agents from 0.17.0 or earlier. In those releases, any value above `0` lets the deployment delete files that a session still needs. Set it to `0` and apply that change to the old release before upgrading, using Argo CD or a similar tool if that is how you deploy. If you have paused an agent, leave the value at `0` until that agent's sessions have run again.